To get a list of API keys from the Claude API's beta organization API, a client sends a GET request to `/v1/organizations/api_keys`, with no key ID in the path. Appending an ID, as in `/v1/organizations/api_keys/{api_key_id}`, would instead look up a single key through Retrieve API Key. The GET call on the bare base path is the List API Keys endpoint.